**Added my server to Claude at `https://tools.example.com/MCP`. The embedded site in my MCP App is blocked. Why?**

Look at the capital letters in the path. For embedded sites (websites an MCP App loads in an `<iframe>` inside its view), a connector added by URL counts as custom only if its path is lower-case and contains no `%`, `;`, or `//`. A capital letter or any of those characters means the connector doesn't count as custom, and Claude blocks its origins.

Serve it at a path such as `https://tools.example.com/mcp` and add that address. If the site still doesn't load, remember that embedded sites for custom connectors are available only to a limited set of organizations, not in every conversation, and only after the user allows the origin.